**Why cma-dispatcher cannot read back a nonce Secret**

Once a sandbox's nonce Secret exists, the dispatcher that wrote it has no way to read it, modify it or remove it. This is how Anthropic's `cma-dispatcher` works with `-claim-mode direct`, the mode in which it creates a Sandbox for each CMA session and only the pod's fetch container reads the nonce, through an env valueFrom. The limit comes from the dispatcher's RBAC, which grants exactly one verb on `secrets`: `create`.